# The container stack behind an Anthropic MCP tunnel

An Anthropic MCP tunnel lets Claude call an MCP (Model Context Protocol) server that runs inside a private network. The mcp-tunnels plugin, published in the anthropics/claude-plugins-official repository, includes a command, `/create-docker-mcp-tunnel [deployment-dir]`, that carries the MCP tunnels quickstart from nothing to a working tunnel. It relies on Docker Compose and manually supplied credentials, which the command describes as the shortest path for local testing. Without a path argument, its files go in `./mcp-tunnel`.

The command builds up to three containers on the user's machine.

**mcp-proxy** is Anthropic's proxy. It has three jobs: it terminates the inner TLS handshake with a certificate that the user controls, it validates the IP addresses of upstream servers, and it routes requests by hostname.

**cloudflared** is the tunnel agent. Its connection to the Anthropic tunnel edge is outbound-only, and it shares the network namespace of mcp-proxy.

**hello-mcp** is optional. This sample FastMCP server is added only when the user does not yet have an MCP server to expose.

Because cloudflared dials out, the host needs outbound access and nothing more. It must reach `api.anthropic.com:443`, and it must reach the tunnel edge, the ranges `198.41.192.0/19` and `2606:4700:a0::/44`, on port 7844 over both TCP and UDP. No inbound ports are opened.

Once the containers are running, Claude reaches the routed server at an address of this form:

```
https://<subdomain>.<tunnel-domain>/<path>
```

Nothing on the host listens on a public port.